**Approval records in async tools applications**

Approval records are the application's own record of whether an approval or check has passed for a risky step such as a deploy, refund, or payment. With async tools on the Claude Messages API, where Claude keeps working while a slow call runs, the application should refuse the risky tool call until these records show a pass. The records should be filled from the approver or the checking system itself. Nothing that Claude sends, and no text that a tool passes on, should fill them.